**When and where Claude can reach tunneled MCP servers**

Both the Messages API and Claude Managed Agents can reach your private Model Context Protocol (MCP) servers once two conditions hold: the tunnel stack inside your network has connected, and the tunnel's CA certificate is active. A tunnel in that state is called active. These MCP tunnels on Claude Platform are a research preview, and one made in the Claude Console can't be used as a claude.ai connector. Using the servers from claude.ai takes a separate MCP tunnel in Claude Enterprise.